`client.on()` is how the Component View of the Zoom Meeting SDK Web subscribes to events, and it has its own event names. It expects `'connection-change'` rather than `'onMeetingStatus'`, `'user-added'` rather than `'onUserJoin'`, and `'user-removed'` rather than `'onUserLeave'`. The troubleshooting guide in the partner-built Zoom plugin (anthropics/knowledge-work-plugins) gives these names as the fix for Component View callbacks that never trigger.

```javascript
client.on('connection-change', callback);  // Not 'onMeetingStatus'
client.on('user-added', callback);          // Not 'onUserJoin'
client.on('user-removed', callback);        // Not 'onUserLeave'
```